**Automatic context management in Claude**

Automatic context management is a feature for users on paid Claude plans (Pro, Max, Ultra, Team, Enterprise) who have code execution enabled. As a conversation nears the limit of the context window, the amount of content Claude can take in, Claude summarizes earlier messages to free space for new content. In most cases this lets the conversation continue indefinitely. The feature works only with code execution enabled, and rare edge cases, such as a very large first message or a system error, can still run into context window limits.